**Create External Key**

Create External Key is an operation in the External Keys group of the Claude API's beta organization endpoints. It creates an external key config, and the new config is owned by the caller's organization. The request is a `POST` to the collection path, with no key ID in the URL:

```
POST /v1/organizations/external_keys
```

The same path answers `GET` for listing configs, so the HTTP method decides whether a call creates or lists.